Sofía wants a status light in her travel-booking agent's interface that shows whether the session is busy. She wrote a handler for state reports, saw nothing arrive, and once it did work, her "done" chime sometimes played twice.

Both symptoms trace to how `SDKSessionStateChangedMessage` (`type: "system"`, `subtype: "session_state_changed"`) works in the TypeScript Agent SDK. A host receives it only after setting the environment variable `CLAUDE_CODE_EMIT_SESSION_STATE_EVENTS=1`. Claude Code may also report the same state more than once, so each message tells the session's current state and doesn't necessarily mark a transition. To act only on real changes, Sofía compares with the last value herself:

```typescript
import { query } from "@anthropic-ai/claude-agent-sdk";

let last: string | undefined;

for await (const message of query({ prompt: "Find flights to Lisbon" })) {
  if (message.type === "system" && message.subtype === "session_state_changed") {
    if (message.state !== last) console.log("state is now", message.state);
    last = message.state;
  }
}
```